Two administrators compare their Claude Code policies over lunch. Omar only cares that staff stay on Sonnet and Haiku, in any version. Ji-woo's testers need the short name `sonnet` to mean Sonnet 5 specifically.

For Omar, restricting model families is enough, so he adds `enforceAvailableModels: true` to his non-empty `availableModels` allowlist in managed settings and stops there. That key extends the allowlist to the Default option.

Ji-woo needs one more piece, an `env` block that pins which version a permitted alias resolves to:

```json
{
  "availableModels": ["sonnet", "haiku"],
  "enforceAvailableModels": true,
  "env": {
    "ANTHROPIC_DEFAULT_SONNET_MODEL": "claude-sonnet-5"
  }
}
```

In Claude Code, `ANTHROPIC_DEFAULT_SONNET_MODEL` controls what the `sonnet` alias resolves to. Remove the `env` block and the file is Omar's policy.